**Memory isolation attempts that fail for self-hosted Claude Code sessions**

Capping the total memory of a Claude Code session, or separating it from sessions under the same memory limit, takes a dedicated runner at `--capacity 1` with a limit of its own. Two other approaches don't work in a self-hosted environment (public beta, Team and Enterprise plans). One is enforced by the kernel per process, so it can't bound a session's combined use: a memory `ulimit` like `ulimit -v` in the wrapper script. The other leaves sessions unseparated on Kubernetes whichever value you choose: the kubelet's `singleProcessOOMKill`.